**Comparison: the ephemeral path and the server path in claude-cookbooks agent hosting**

The `claude_agent_sdk/hosting/` directory of Anthropic's claude-cookbooks repository gives its research agent two ways to execute. The script `entrypoint.sh` dispatches between them, either performing an ephemeral run or starting the server.

| | Ephemeral path | Hybrid path |
|---|---|---|
| File | `run_once.py` | `server.py` |
| Form | One prompt | FastAPI + SSE server |
| Output | The result is printed | A `text/event-stream` response |
| Ending | Exits | Does not self-terminate |

The ephemeral path is fully described by its three steps: accept one prompt, print the result, exit.

The hybrid path speaks HTTP and streams with SSE, short for server-sent events. A caller sends `POST /sessions/{session_id}/messages` with the body `{"prompt": "<user message>"}` and receives a 200 response. The same endpoint both starts and continues a conversation, since an existing session is resumed and a missing one is created. Each response is limited to the new turn's events and leaves history out.

Output on the server path arrives as typed events of three kinds. A `message` event carries a serialized SDK message, which is a SystemMessage, an AssistantMessage or a ResultMessage. A `done` event signals that the turn is complete. An `error` event carries data in the shape `{"message": "..."}`.